# Comparison: agent features in Claude Code 2.0.42 to 2.0.60

Several releases of Claude Code, Anthropic's agentic coding tool, dealt with agents. Some changed where work runs, and others changed how an agent is configured or observed.

## Where work runs

| Feature | Version | Behavior |
|---|---|---|
| Message starting with `&` | 2.0.45 | Sends a background task to Claude Code on the web |
| Background agent support | 2.0.60 | Agents run in the background while the user works |

Each release carried other additions. Version 2.0.45 brought support for Microsoft Foundry. Version 2.0.60 introduced the `--disable-slash-commands` CLI flag, which turns off all slash commands, and put the model name into "Co-Authored-By" commit messages.

## Choosing an agent for the main thread

Version 2.0.59 added a setting and a flag that work together. The `agent` setting configures the main thread with a specific agent's system prompt, tool restrictions and model. The `--agent` CLI flag overrides that setting, and it does so for the current session.

## Configuring and observing agents

In 2.0.43, custom agents gained a `permissionMode` field, and a skills frontmatter field let authors declare skills to auto-load for subagents.

Hooks, which respond to named events, cover both ends of a subagent's run. `SubagentStop` hooks received the `agent_id` and `agent_transcript_path` fields in 2.0.42, and the `SubagentStart` event followed in 2.0.43. Version 2.0.43 also added `tool_use_id` to two types, `PreToolUseHookInput` and `PostToolUseHookInput`.